**Which OAuth URLs must Claude itself be able to reach for an MCP server behind an MCP tunnel in Claude Enterprise? I need a list.**

Claude calls three things: the metadata, the token endpoint, and the dynamic client registration endpoint if you use one. Each must be public or on a tunnel hostname, which is an address such as `https://auth.abc123.tunnel.anthropic.com` that only Claude can connect to.

By default, Claude learns the URLs from two metadata documents:

- The authorization server's metadata, usually served at `/.well-known/oauth-authorization-server` or `/.well-known/openid-configuration`
- The MCP server's `/.well-known/oauth-protected-resource`

The authorization endpoint is missing from Claude's list because the member's browser calls it. That one must be public or on a corporate network that the device is on.